**Connect token vs. setup token on an MCP tunnel: aren't these basically the same credential?**

They grant different powers on a Claude Enterprise MCP tunnel. A connect token is what a tunnel client connects with, and any client that connects with it can receive any request for the tunnel. A setup token concerns certificates: whoever holds it can add or revoke a certificate authority (CA) on the tunnel.

The Owner creates them on the tunnel's page in claude.ai, under **Connect tokens** and **Setup tokens**. Each token is shown only once, so the Owner has to copy it at creation. The Owner then sends the tokens to the engineer through the organization's secrets manager. A setup token isn't created when the engineer uses their own certificates.